Swapping one flag rescues a particular failed admin login in the Claude Platform `ant` CLI. In the `ant auth login` command, drop `--admin`, put `--scope "org:admin"` in its place, and run the sign-in commands again. The token you get manages your Claude Console organization, though calling Claude with it isn't possible. The failure that this workaround addresses reports the following message: `This organization doesn't allow signing in without an API key`.